**An answer alone is not the whole test**

For each test question about a document, the fresh reader is asked for more than the answer itself. It should also say whether anything was ambiguous or unclear, and identify the knowledge or context that the document takes as already known. This three-part response is requested from Reader Claude, a new Claude conversation that the user opens, during manual Reader Testing in doc-coauthoring, the document-writing skill found in Anthropic's anthropics/skills GitHub repository.